The macro-rates-monitor skill is the companion to the `/macro-rates` command in the LSEG Financial Analytics Plugin, a partner-built plugin in Anthropic's anthropics/financial-services repository. The command file sets out the workflow for building a macro and rates dashboard and points to this skill for domain knowledge on macro-rates analysis. According to the plugin's README, each command in the plugin is backed in this way by a corresponding skill.